**The `au` and `jp` prefixes on Amazon Bedrock**

`au` and `jp` are inference profile prefixes that fewer Claude models take than `global`, `us` or `eu`. Anthropic lists `jp` for eight models: Claude Opus 5.5, Opus 4.8, Opus 4.7, Sonnet 5.5, Sonnet 4.6, Sonnet 4.5 (deprecated), Haiku 5.5 and Haiku 4.5. Each of those eight supports all five prefixes. `au` covers eleven models, which are the same eight along with Claude Opus 5, Opus 4.6 and Sonnet 5. AWS adds prefixes over a model's life, so its model cards may show more.